**I'm staring at an empty organization instructions box for Claude. Any examples to start from?**

Organization instructions, which Owners and Primary Owners on Claude Team and Enterprise plans set for chat, Claude Cowork, and Claude Code, can cover:

- **Team identity:** "When users ask about 'our product,' they mean Acme Cloud."
- **Communication standards:** "Respond in formal English. Use active voice."
- **Response formatting:** "Prefer concise responses under 300 words."
- **Domain context:** telling Claude that "claims" means insurance claims, not legal claims.
- **Referral guidance:** directing HR policy questions to an HR contact rather than giving specific policy advice.
- **Data handling reminders:** "Don't include customer names, account numbers, or other personally identifiable information in responses or generated artifacts."